Tomás maintains an open-source library and runs a helper in Claude Code that scans long log files. He wants that routine work on a lower-cost model than his main conversation uses. Since the helper is a custom subagent, defined in a Markdown file with YAML frontmatter, the `model` field sets this.

```yaml
---
name: log-scanner
description: Scans log files and summarizes errors
model: haiku
---
```

Accepted values are the aliases `sonnet`, `opus`, `haiku`, and `fable`, a full model ID such as `claude-opus-5-5`, or `inherit`. Claude Code follows the subagent model order and uses the first source that sets a model: an alias Claude passes when starting the subagent, then the `model` field, then the `CLAUDE_CODE_SUBAGENT_MODEL` environment variable, then the main conversation's model (or the spawning subagent's, for a nested one). Omitting the field leaves the choice to that order.